"Do we need to request a second credential?" asks the platform lead at a podcast hosting service, who wants tamper evidence for the records of Anthropic's access events. No new credential is needed. The Access Transparency transparency log (in beta) is an append-only, signed record of those events, and it is read with a Compliance Access Key that has the `read:compliance_activities` scope. The Compliance API Activity Feed uses that same key and scope.

The lead should also review who already holds such keys. The transparency log has no permission of its own. Every key able to read the organization's Activity Feed, whether issued for the organization or for its parent, can read the full log. That includes the event fields stored in entry bundles, which hold the log's leaf bytes.